A Slack message from Claude that opens with `:warning: Heads up` means Claude Tag usage is approaching a monthly cap. The text states what share of the limit is already used and points readers to an Owner of their Claude organization as someone who can raise it. This message is the heads-up for the Claude Tag spend limit, or for a channel's own per-channel limit.